**When a Zoom Contact Center sample, the SDK headers and the docs all say different things, which one do I believe?**

Believe the current official docs first. The contact-center skill in the partner-built Zoom plugin for Claude advises treating samples as architecture guidance and not as an immutable source of truth. It sets this order for resolving conflicts:

1. Current official docs.
2. Current platform API reference.
3. Latest shipped SDK headers/binaries.
4. Samples.

Under that ranking, a sample loses to any of the other three, and the shipped headers or binaries rank below both the official docs and the platform API reference. Samples still serve as a guide to how a Zoom Contact Center integration is structured.